**If I leave `ask-session` in my Claude Desktop tool policies, does it simply fall back to asking?**

Only in one of the three places. Claude Desktop v1.40609.0 (2026-08-27) deprecated `ask-session` in favor of `ask`, and accepted it until October 7, 2026, 12:00 PM Pacific Time. After that it is treated as an unrecognized value, with a different outcome per location:

- In `builtinToolPolicy`, a built-in tool gets `ask`.
- In `orgPluginSettings[].tools[].permission`, a plugin-delivered tool becomes `blocked`.
- In `managedMcpServers[].toolPolicy`, the managed server's entry is invalid.

Replace `ask-session` with `ask` in all three.